# Troubleshooting messages on the Claude Code `/usage` screen

These entries cover `/usage` on Pro, Max, Ultra, Team, and Enterprise plans, where it shows usage bars for plan limits and rows of recommended changes.

**A failure note appears with the usage bars.**
The request for your plan limits failed, most often because the usage endpoint is rate limited. Claude Code displays the note along with any bars it already has. Press `r` to retry.

**`Showing last-known usage`**
The bars on screen are not fresh. They were saved on this machine within the past 60 minutes.

**`rate limited until 3:14am`**
Claude Code can't fetch your plan limits again before the stated time. The message does not mean your work with Claude is limited. Pressing `r` early brings back the same message, and pressing it after that time loads fresh data.

**The footer has no `f` hint.**
The `f` fix shortcut, which has Claude Code act on the recommendations it can, needs v2.1.305 or later. The hint is also hidden whenever Remote Control is connected.

**`Nothing was sent. Turn off Remote Control to use fixes.`**
Remote Control connected while `/usage` was already open, so pressing `f` closed the screen with this message. Disconnect Remote Control, run `/usage` again, and press `f`.

**The hint says `f to fix 2 of 3`, and one row was skipped.**
This is expected. The first number counts the rows Claude Code acts on, and the second counts the rows shown. A hint with no `of`, such as `f to fix both`, is the one that covers every row shown.